The owner of a small consultancy is about to let his staff sign in to a web research add-on for Claude, and he asks a practical question: once they are signed in, how are the calls charged?

For Parallel Search, a plugin in the Claude marketplace, the listing answers in one sentence: "Signed-in calls are billed at Parallel’s API rates after any included usage." Whatever usage is included gets used first, and calls beyond it are charged at the rates Parallel sets for its API.

This matters most for the features that require sign-in, which are Research, advanced image search and monitoring. With monitoring, each scheduled run is billed. Search, Fetch, Decisions and fast image search also work without a Parallel account, subject to usage limits.